**Suppose someone asks my bot for stock prices and my catalog has nothing like that. When Claude's tool search comes up dry, do I get an error code I should catch?**

There is nothing to catch, because the Claude API treats a search with no matches as a normal outcome. The tool search tool runs and returns its usual result object with an empty list:

```json
{
  "type": "tool_search_tool_result",
  "tool_use_id": "srvtoolu_01ABC123",
  "content": {
    "type": "tool_search_tool_search_result",
    "tool_references": []
  }
}
```

`tool_references` is the array of pointers to discovered tools, so `[]` means that the search completed and found none. A real execution failure looks different: its nested type is `tool_search_tool_result_error`, and it includes an `error_code`.